Billing history is the new name of the History page in Claude's Organization settings. The rename comes with the new menu for Team and Enterprise plans, which also files the page under the Spend section next to Billing and Usage. It applies only to organizations that have a History page; not every organization has one.